**Claude in Slack forgets everything and only acts when pinged, right?**

That described the earlier Claude in Slack, the Legacy generation that is now retired. It had no memory and did no proactive work.

Claude Tag, the second generation of the Claude app in Slack, has both. For memory, each channel keeps its own entries, and Claude also has workspace notes that are shared from public channels. For proactive work, Claude Tag offers routines and channel watching. A routine is a scheduled or run-once task that Claude runs on its own, such as a daily digest or a channel watch, and anyone in a channel can ask Claude to set one up.